Nadia, a statistics tutor, borrowed a colleague's project for a probability lesson. She typed "Roll a d20" in VS Code's Copilot Chat and saw the agent run a command with 20 in it, although the instruction file she had opened has a placeholder in that spot. She wants to explain to her students what happened.

The file is the `SKILL.md` of an Agent Skill named `roll-dice`, and two stages followed her request. In activation, the agent matched her words to the skill's `description` and loaded the full `SKILL.md` body into context. In execution, it carried out the body's instructions and adapted them to the request. The body contains this command:

```bash
echo $((RANDOM % <sides> + 1))
```

The agent replaced `<sides>` with 20 and ran:

```bash
echo $((RANDOM % 20 + 1))
```